The owner of a bicycle repair shop keeps checking one supplier's product page by hand, waiting for a part to get cheaper or come back into stock. He forgets some days and suspects he has already missed a deal.

A recurring check is what he needs, and the TinyFish plugin for Claude provides it through `tinyfish-monitor`. The component uses TinyFish Monitors, which work in two ways: they monitor website changes on any web page, or they track a topic across the web over time. For a single page, it sets up a recurring monitor on a URL, with price tracking, a price drop and availability among the listed uses. The shop owner would put a recurring monitor on the supplier page's URL. If he later wanted to follow a subject across many sites, topic tracking is the other mode.